Anthropic's content moderation cost estimate for Claude models is built on a hypothetical social media platform receiving 1 billion posts per month. Each post is assumed to be 100 characters long, giving 100B characters in total. At an assumed rate of 1 token per 3.5 characters, that comes to about 28.6B input tokens. On the output side, the estimate assumes 3% of messages are flagged and each flagged message produces 50 output tokens, for a total of 1.5B output tokens per month.